Novelists using a plotting tool choose their Claude model from a dropdown. The developer wants to enable a "show what it's working on" toggle only for models that can supply such lines.

The feature behind the toggle is thinking titles, short status lines that the Messages API streams while Claude thinks. It is in beta and works on Claude 4 and later models, with either adaptive thinking or extended thinking. These model IDs are supported:

```text
claude-fable-5-2       claude-mythos-5-2
claude-fable-5-1       claude-mythos-5-1
claude-fable-5         claude-mythos-5
claude-mythos-preview  claude-opus-5-6
claude-opus-5-5        claude-opus-5
claude-sonnet-5-6      claude-sonnet-5-5
claude-sonnet-5        claude-haiku-5-5
claude-haiku-4-5-20251001
claude-opus-4-8        claude-opus-4-7
claude-opus-4-6        claude-sonnet-4-6
claude-opus-4-5-20251101
```

When the toggle is on, the tool streams the request, sets `thinking.display` to `"titles"`, and sends the `thinking-display-titles-2026-12-01` beta header. On Amazon Bedrock's `bedrock-runtime` endpoint, Claude 4.6 and earlier models might reject that header with a 400 error.